Amara stages houses for sale, and tomorrow she meets an owner about an empty bedroom. A paragraph of suggestions in a chat window will not do for that meeting. She wants a completed overhead layout as a file, with a link that she can open.

The Interior Design AI plugin in the Claude marketplace includes a skill for this case, named `room-plan-composition-megascenes`. Its description states both when it applies and what Claude is to do: "Use when the person wants a finished top-down room plan: create the finished file with MegaScenes and give them its file link." Amara's request meets the condition, because she is asking for a finished plan seen from above. The skill's instruction to Claude then has two steps: build the finished file using MegaScenes, and hand her the link to that file.